**Where PromQL, LogQL, SQL and TraceQL go in a Grafana query**

PromQL and LogQL both go in a field called `expr`, but the query mode is set differently. A Prometheus query sets `instant: true` (point in time) or `range: true`, whereas a Loki query sets `queryType` to `range` or `instant` and has `maxLines`. SQL for `postgres`, `mysql` or `mssql` goes in `rawSql`, with `format` as `table` or `time_series`. TraceQL for Tempo goes in `query` beside `queryType`, and Graphite relies on `target`. These shapes apply to Grafana's `/api/ds/query`, per the grafana-api skill reference in Anthropic's claude-tag-plugins repository.